**Can meta-ads-cross-platform-reporting put Facebook and Instagram results in the same report?**

Yes. That skill, part of the Meta Ads Skills - Automations.app plugin in the Claude marketplace, builds a Meta performance scorecard for Facebook and Instagram. The listing names three qualities of the scorecard: stable metrics, breakouts, and freshness. A marketer who advertises on both platforms would turn to meta-ads-cross-platform-reporting for a performance scorecard that covers the two. It is one of the twelve AI agent skills for cross-platform Meta advertising that Automations.app packages in the plugin.